**Q: My agent was generating a big dataset when the one-hour cutoff hit. Will the half-written output still be there, or does the new sandbox start clean?**

That depends on the directory it was writing to. In self-hosted Claude Managed Agents on Kubernetes or Docker Compose, a sandbox stops after about 1 hour and the turn moves to a new one. Everything in `/workspace`, the sandbox's working directory, is kept across that move, and this includes whatever the interrupted tool call left behind. A partial file such as `/workspace/data.csv` will therefore still be on disk.

Anything under `/tmp` is lost. Because leftovers in `/workspace` persist, a command that gets run again may find its own incomplete output from the first attempt, so write it to handle that case.